**Minimal Python call: new review rule, cache intact**

*Code reviewer built on Claude Opus 5.6. Need to start demanding type annotations mid-session and keep cache hits. Shortest working shape?*

With the Anthropic Python SDK, set the top-level `cache_control` field to turn on automatic prompt caching, leave `system` untouched, and add the rule as a `role: "system"` message after the last user turn:

```python
client = anthropic.Anthropic()

response = client.messages.create(
    model="claude-opus-5-6",
    max_tokens=1024,
    cache_control={"type": "ephemeral"},
    system="You are a code review assistant. Be concise.",
    messages=[
        {"role": "user", "content": "Review process() in utils.py for performance issues."},
        {"role": "assistant", "content": "Consider a generator for large inputs."},
        {"role": "user", "content": "Now review the calling code that invokes process()."},
        {"role": "system", "content": "From now on, every suggestion must include explicit type annotations."},
    ],
)
```

The earlier turns stay identical, so a prefix cached by the previous request is still readable. A conversation this short is below the minimum cacheable prompt length, so caching only starts once it grows.